Updating a workspace's rate limits through the Anthropic CLI (`ant`) dated from 2026-10-19 and version 1.43.0. Working with Claude Code managed settings followed a month later, on 2026-11-19, in 2.12.0, and External Storage came on 2026-11-23 in 2.13.0 as a beta addition. All three features were added to the same API, the Admin API.